`next_message` and `run_until_finished` pair up for manual stepping in the Claude Ruby SDK's tool runner (beta). The first runs one turn and returns only after that turn's assistant message and tool result are in `runner.params[:messages]`. The second completes the rest of the loop.

```ruby
message = runner.next_message
puts message.content
runner.run_until_finished
```

Reassigning `runner.params[:messages]` takes over message history only when it happens inside an `each_message` or `each_streaming` block.